**Who supplies what: platform, repository and business**

The merchant agent in anthropics/commerce-agents helps a business's staff run the back office. In `merchant-agent/managed-agents` it runs as an Anthropic-hosted agent on the Managed Agents API, a beta. Three parties share the work.

*Anthropic's platform* runs the loop and holds the session.

*The repository* supplies the skills, the prompt and the tool contracts.

*The business* hosts the MCP server that fronts its back-office systems, and it operates the portal that staff use. The server stages every change and applies one only when the platform's approval prompt has been answered.

The tools divide along the same line. The `merchant` MCP server provides 18. Ten of them read: `get_business_snapshot`, `query_metrics`, `get_campaign_performance`, `search_listings`, `get_listing`, `get_inventory_alerts`, `get_order_issues`, `get_pricing_context`, `get_pending_changes` and `recall_memories`. Five stage a proposal: `stage_listing_update`, `stage_price_update`, `stage_inventory_action`, `stage_promotion` and `stage_campaign`. The last three are `discard_change`, `save_memory` and `apply_change`. The portal executes four more, the presentation tools `present_metrics`, `present_digest`, `present_change_preview` and `present_suggestions`.

One item in the directory uses a different runtime. `scheduled-digest/` is a headless digest run, and it uses the Messages API runtime and not the hosted agent loop. It is meant to be launched by a job scheduler.